Dev is building search over his firm's technical manuals so that Claude can answer from them. He needs a service that turns passages into embeddings, the vectors used to find relevant text, and his manuals are full of specialist vocabulary.

Voyage AI fits this need. According to a reference answer in the evaluation set of the Claude Cookbook's retrieval augmented generation (RAG) guide, published July 2, 2024, Voyage AI is Anthropic's recommended embeddings provider. The same answer says that it offers customized or fine-tuned models for specific domains and for individual customers, which addresses Dev's vocabulary concern.

The guide itself follows that recommendation, pairing Voyage AI embeddings with an in-memory vector database. Its Python notebook installs both libraries:

```python
%pip install anthropic
%pip install voyageai
```

Dev needs two API keys, one from Anthropic and one from Voyage AI.